**Q: Before every sales call I spend ages scrolling through our CRM trying to remember which past deals looked like the one I'm working. Can Claude take any of that off my plate?**

Yes. With your CRM (the system that holds your opportunity records) connected, Claude can pull the opportunities comparable to your current deal and analyze them in seconds. It then shows you the patterns that matter for the conversation you're about to have. This replaces the manual hunt where you search records and rely on memory. You tell Claude about the deal in front of you and what you want to learn from similar ones, and Claude does the finding and comparing.